`configs` on the `agent_toolset_20260401` toolset controls individual tools in a Claude Managed Agents (beta) agent definition. Each item names a tool, and `"enabled": False` switches it off. The toolset sits in `tools` next to other entries, such as the `mcp_toolset` for a GitHub MCP server declared under the name `github`. This Python list disables `web_search` and `web_fetch`:

```python
tools = [
    {
        "type": "agent_toolset_20260401",
        "configs": [
            {"name": "web_search", "enabled": False},
            {"name": "web_fetch", "enabled": False},
        ],
    },
    {"type": "mcp_toolset", "mcp_server_name": "github"},
]
```